The LILT plugin, according to LILT's listing in the Claude marketplace, integrates "high-quality, guaranteed translation capabilities" directly into a user's Claude instance. The listing also says the plugin brings the brand's unique context to the place where the user already works. Both the quality claim and the word "guaranteed" are LILT's own description of its translation service.